**Haiku 5.5 with thinking off: measured results**

The Claude Cookbook's latency optimization guide (published November 2, 2026) ran a claims desk agent on Haiku 5.5 with `thinking: {"type": "disabled"}`. At `high` effort, p50 (median task time) dropped 1.2 seconds, from 4.9s to 3.7s, and p90 (90th-percentile task time) dropped 6.8 seconds, from 15.7s to 8.9s. Accuracy fell 24 points, from 97.5% to 73.5%. With thinking still off, `medium` and `low` effort saved a little more time and scored 70.9% and 72.0%.